**`bash_code_execution_output` items in Agent Skills responses**

`bash_code_execution_output` is the item type that represents a generated file when Claude uses an Agent Skill, such as the pre-built PowerPoint Skill, through the Messages API. With current code execution tool versions, these items sit inside a `bash_code_execution_tool_result` block of the response. The names mention Bash because the code execution tool runs the Skill's code through its Bash sub-tool. Python SDK code that loops over `response.content` finds the enclosing block with this test:

```python
block.type == "bash_code_execution_tool_result"
```